**`workspace_ids`, `applies_to_all_workspaces` and service account membership**

`workspace_ids` and `applies_to_all_workspaces` are two fields through which a federation rule (`FederationRule` in the Claude API) is enabled for workspaces. For a rule enabled in either way, the target service account must be a member of the workspace that the minted OAuth access token is scoped to. The service account is implicitly a member of the default workspace. One exception exists: rules that carry only the legacy `workspace_id` binding do not enforce this membership requirement.